**Checking whether a CMEK key passed its encrypt/decrypt roundtrip**

Validation of a CMEK external key config against the customer's KMS involves an encrypt/decrypt roundtrip, and the Claude Compliance API activity feed keeps the outcome. It is stored as `"success"`, `"failure"` or `"unspecified"` in a field called `validation_result`. That field belongs to activities of type `org_external_key_validated`, which this request selects:

```
GET /v1/compliance/activities?activity_types[]=org_external_key_validated
```